An engineer building a coding-exercise generator needs the agent's code to install public packages, and he is looking for the place to describe the machine that code runs on.

In Claude Managed Agents (beta), that place is the environment, the configuration for where sessions run. A session is a running agent instance. When his application sends a user event to a session, the service provisions a sandbox, and the environment configuration determines how that sandbox is built. This Python SDK example defines a cloud sandbox with `limited` networking and package managers allowed, so code in it can reach public package registries and code hosts:

```python
from anthropic import Anthropic

client = Anthropic()

environment = client.beta.environments.create(
    name="exercise-env",
    config={
        "type": "cloud",
        "networking": {"type": "limited", "allow_package_managers": True},
    },
)
```

He passes `environment.id` as `environment_id` when he calls `client.beta.sessions.create`.